A backend engineer at an events company is reviewing the code that keeps their Zoom connection logged in. He notices that it saves one renewal credential at first sign-in and sends that same value every time access needs renewing.

That credential is the refresh token, and the pattern is a known error. The `/setup-zoom-oauth` skill, from the partner-built Zoom plugin in Anthropic's knowledge-work-plugins repository, lists two related common mistakes. One is forgetting refresh-token behavior and token lifecycle handling. The other is "Reusing an old refresh token after a successful refresh instead of storing the newly returned one." The fix is to save the refresh token that comes back from each successful refresh and use it in place of the old one. The skill's workflow gives this its own step, the fourth of five: define token storage and refresh behavior.